# The Ledger Reconciliation Report in TRES Finance

TRES Finance is a blockchain accounting product, and its plugin for Claude Code includes a skill, tres-report-advisor, that recommends which TRES report to use. That skill's report catalog describes Ledger Reconciliation as the most comprehensive reconciliation, with 5 check layers. The report's API type is `RECONCILIATION_LEDGER`, and it belongs to the Reconciliation Reports category.

The Excel export has 7 tabs: Summary, Inventory Reconciliation, Running Token Reconciliation, Running Fiat Reconciliation, Historical Token Reconciliation, Historical Fiat Reconciliation and Roll Forward Reconciliation. The catalog advises beginning with Summary and drilling down into the others only when checks fail.

Its raw_data holds 57 columns. Some identify the balance: Balance ID, Wallet Name/Address, Asset Name/Symbol and Platform. Others carry amounts marked (T/$), for token and dollar values: Open/Close Running Balance, Open/Close Historical Balance, Open/Close Reversed Balance, Inflow/Outflow/Fees and Slippage. Realized Gains ($), Unrealized Gains ($), the Check columns, Has Price? and Unit Prices are also among the key columns.

Five uses are listed for the report. Month-end close sign-off relies on the pass/fail result on the Summary tab. Discrepancies between on-chain and book balances are examined on the Historical tabs. The report also serves roll-forward validation, slippage investigation and delivery to an auditor as a full package.

Three other TRES reports are related to it. Asset Roll Forward is a simpler quantity check, Cost Basis Roll Forward is the cost basis version, and Asset Balances Archives provides point-in-time snapshots. When a user needs only a simple roll-forward, the catalog notes that Asset Roll Forward is the lighter choice.